**`client.beta.sessions.create` with several memory stores**

The Anthropic Python SDK method `client.beta.sessions.create` starts a Claude Managed Agents session from an `agent` reference, an `environment_id` and a `resources` list. To attach more than one memory store (a persistent set of files the agent can use), `resources` takes one `memory_store` entry per store, up to eight. Memory stores are in public beta, and the SDK supplies the `anthropic-beta` header automatically.

```python
session = client.beta.sessions.create(
    agent={"type": "agent", "id": agent.id, "version": agent.version},
    environment_id=environment.id,
    resources=[
        {
            "type": "memory_store",
            "memory_store_id": store.id,
            "access": "read_write",
            "instructions": "This customer's personal preferences.",
        },
        {
            "type": "memory_store",
            "memory_store_id": catalog.id,
            "access": "read_only",
            "instructions": "Brand-wide product guidance. Consult before recommending items.",
        },
    ],
)
```